`inference_data_privacy.human_review` must be set to type `disabled` in the same Claude Admin API request that attaches a customer-owned Amazon S3 bucket while Anthropic Human Review is on. Otherwise the attach fails with `human_review_on_with_external_storage`. Enterprise Frontier Safeguards (EFS, beta) needs that review off, and turning it off can take up to 2 hours, during which Anthropic's review team might still review the workspace's data. The first successful attach ties the bucket to the organization, so treat it as permanent. In Python:

```python
client = anthropic.Anthropic()

workspace = client.beta.organization.workspaces.update(
    "wrkspc_01JwQvzr7rXLA5AGx3HKfFUJ",
    inference_data_privacy={
        "safeguards_storage": {
            "type": "external",
            "external_storage_id": "estrg_01SDCCSbTxrXDpWc1phhtcfK",
        },
        "human_review": {"type": "disabled"},
    },
    betas=["efs-2026-10-01"],
)
```